**I've been burned by automation tools before. If I add Facebook Ads by Markifact to Claude, can it just start changing my budgets on its own?**

Not according to its Claude marketplace listing, which says "Every change waits for your approval." That matters because the plugin does have a wide reach. Markifact's Facebook Ads MCP, the part of the Facebook Ads by Markifact plugin that does the work, is described as building Facebook and Instagram campaigns, ad sets and ads. It also manages budgets, bids, audiences and creatives. So a budget adjustment or a new ad set is within its scope, but the listing's claim is that each such change is held until you approve it.